# Incident review: a weather bot that crashed on streamed tool input

**Summary.** A weather bot integrated directly with the Claude Messages API, with streaming on. It crashed whenever Claude called its `get_weather` tool, and a first fix introduced a hang.

**First fault.** The Python handler ran `json.loads` on every `input_json_delta`, the delta type that updates the `input` field of a `tool_use` block. A typical delta looked like this:

```json
{"type": "input_json_delta", "partial_json": "{\"location\": \"San Fra"}
```

The `partial_json` value is a fragment of a JSON string. Only the final `tool_use.input` is an object, and it always is one.

**First fix.** The handler concatenated the fragments and parsed them when `content_block_stop` arrived. Two alternatives were open: partial JSON parsing with a library such as Pydantic, or the SDK's streaming helpers, which in the Python and TypeScript SDKs also expose the parsed `input` incrementally.

**False alarm.** Logs showed quiet gaps followed by bursts of deltas. This is default behavior. The API holds each key and value of `input` until it is complete and then emits it as several `content_block_delta` events of chunked partial JSON, so events can pause while a value is being generated.

**Second fault.** After the team adopted strict tool calls, the handler waited for every block to close before it processed anything further. The input of a strict tool call might come all at once at the end of the call, and the `tool_use` block can remain open with no `content_block_stop`. No block comes after an open one.

**Resolution.** The handler now keeps reading after an open block and runs tool calls only when the stop reason is `tool_use`.